**We got the dollar amount for our Claude latency experiments approved, so the budget question is closed, right?**

Not quite, for two reasons. A measured latency search on a Claude API workload, where many changes are compared on an eval, can be limited by dollars or by minutes. The plan should say which of the two binds. If you have money to spare but only an afternoon to run passes, minutes are the binding limit, and the plan names them as such.

The price also doesn't stay fixed at the figure you started with. The search runs in stages, and after each one you re-price the rest of the plan from what that stage really cost.